**A coworker's plugin works fine for me in Cowork, but in a regular Claude chat it does nothing. I thought plugins worked everywhere once added?**

That depends on the kind of MCP server the plugin references. Claude plugins can bundle remote MCP servers, local ones or both. When the plugin points to a remote MCP server, adding it makes that server available everywhere. When it points to a local MCP server, it works in Cowork and Claude Code but not in chat. Your symptoms match the local case, so ask your coworker whether the plugin references a local MCP server. If it does, use it from Cowork or Claude Code.